**What does prompt caching cost on Claude Fable 5.1?**

Three rates apply, each per million tokens (MTok). Writing to the cache costs $12.50 / MTok for a 5-minute cache write and $20 / MTok for a 1-hour cache write. Reading cached tokens costs $0.25 / MTok. For comparison, base input on Claude Fable 5.1 is $10 / MTok, so both write rates sit above normal input pricing while a read is just 2.5% of it. If you write 1 million tokens with the 5-minute option, you pay $12.50, and each read of those tokens from the cache adds $0.25. These numbers are specific to Claude Fable 5.1; the read percentage varies among Claude models.